Solve Intelligence is a plugin listed in the Claude marketplace under the tagline "Search, draft, and chart patents". Its listing describes it as a connection between Claude and Solve Intelligence, made so that patent workflows can be carried out directly in Claude. The marketplace page for the plugin offers an "Add to Claude" link and names the tools that the plugin provides.